A project coordinator running a task in Claude Desktop notices that Claude makes changes through a built-in connection without showing the approval card she used to click. For one sensitive action, she wants the card back.

Her task runs in Auto mode, and Claude Desktop v19.39161.1 (2026-12-17, also covering 19.39161.0) changed how the managed setting `managedMcpServers`, the organization's list of MCP servers, behaves there. In a task in Auto mode, the safety check, not an approval card, decides on most write tools of built-in servers. Write tools are the ones that change something.

There is an exception she can use: tools that `toolPolicy` sets to `ask` still ask. She has her administrator set that one tool to `ask` in the server's `toolPolicy`.